**How to roll out risk detection on a self-hosted Claude Managed Agents server**

Risk detection has Claude review your agents' sessions and report risky behavior as findings. The order below gets alerts flowing and lets you see real results before the server starts stopping agents.

**1. Confirm that your server supports it.** Some servers can't run risk detection, so check availability before you plan around the feature.

**2. Connect a mail server.** This is a one-time configuration of your Managed Agents server. With email in place, you hear about it when a daily check turns up new high-risk sessions or pauses an agent.

**3. Enable it for all agents.** You choose which agents are reviewed. Selecting all of them is the recommended setting, because any agent created afterward is covered without further action.

**4. Run a first check.** There is no need to wait for the daily check. Open the console on your server and click **Run check** to start one right away.

**5. Read the findings with automatic pause still off.** Automatic pause is the option that lets the server pause agents with repeated high-risk sessions, and a pause halts whatever sessions the agent is running at that moment. Look at what gets flagged for your particular agents first, keeping in mind that the review can flag a session by mistake, can overlook risky behavior, and skips very large sessions.

**6. Decide on automatic pause.** Turn it on once you know what risk detection reports for your agents.